# The bootstrap endpoint of the Claude Office add-in

The claude-for-msft-365-install plugin, kept in Anthropic's anthropics/financial-services GitHub repository, is admin tooling for configuring the Claude Office add-in. One of its commands, `/claude-for-msft-365-install:bootstrap`, helps an admin build a bootstrap endpoint, a service that delivers per-user MCP servers, skills and dynamic config to the add-in.

A bootstrap endpoint is an HTTPS GET handler that the admin hosts. When the add-in starts up, it calls the handler with the user's Entra token, and the handler answers with JSON for that user. The endpoint exists because structured config such as `mcp_servers` and `skills` cannot travel in flat string attributes.

The response is the last of three config layers. Manifest params come first, extension attrs (per-user attributes delivered through Entra token claims) come second, and the bootstrap response comes third. Each layer overrides the one before it, so for a given user the bootstrap response wins over both the manifest and the attrs. This merged config chain is also what the add-in consults when it fills in a `{{key}}` template. A template such as `{{gateway_token}}` resolves when `gateway_token` is set in the manifest, in an attr or elsewhere in the response, and the endpoint has no need to echo the value back.

The command's instructions tell Claude to establish what the user wants before walking through the specification. Someone who only wants to understand the endpoint gets answers to questions such as what the response shape is, how `{{...}}` works, or why CORS is failing. Someone who is building one is asked whether the handler is new or already exists, and whether it runs on Lambda, Cloud Function, Express, Python or something else. Claude then moves on to scaffolding.